**Questions and answers: Fable, Mythos and model availability in the Claude Messages API**

*Which Fable values does the `model` parameter accept?*
The Claude Messages API (`POST /v1/messages`) lists three: `claude-fable-5`, `claude-fable-5-1` and `claude-fable-5-2`.

*How do their descriptions differ?*
All three mention coding. For `claude-fable-5`, the emphasis is the next generation of intelligence for the hardest knowledge work and coding problems. `claude-fable-5-1` is frontier intelligence for ambitious tasks that span coding, scientific discovery and enterprise workflows. `claude-fable-5-2` is built for the most ambitious work in coding, enterprise workflows and the sciences.

*Which family is aimed at cybersecurity research?*
Mythos. `claude-mythos-5` and `claude-mythos-5-1` are for cybersecurity and biology research, while `claude-mythos-5-2` is built for the most demanding cybersecurity and life sciences research.

*Do the Mythos models have access conditions?*
Two of them state one. Verification programs are the route to `claude-mythos-5-2`, and trusted access programs are the route to `claude-mythos-5-1`.

*A team on `claude-opus-4-5` wonders whether it must move to Fable or Mythos. Must it?*
The recommended migration target is another Opus model, `claude-opus-5-5`. The move has a deadline: `claude-opus-4-5` is deprecated, and its end-of-life date is January 22, 2027.

*How is a version written in the request?*
Versions use hyphens in the value:

```json
{
  "model": "claude-fable-5-2",
  "max_tokens": 1024,
  "messages": [{"role": "user", "content": "Hello, Claude"}]
}
```